Deepak has worked at the same logistics firm for fifteen years and has been added to nearly every directory group along the way. His Claude Code usage is missing from his team's cost total, while newer colleagues with identical settings are counted correctly.

The firm signs in through Microsoft Entra ID and uses the Claude apps gateway to log spend by group. Deepak's `spend.metered` events in the gateway's audit log show `billing_group_ignored: true`, which means the identity provider didn't send the group his request named. Entra ID omits groups for a developer who belongs to more than 200 of them.

The identity administrator fixes this by having Entra send fewer groups while keeping the ones that the firm's settings name, such as the group in Deepak's `attributionProject` key. If Entra sends group Object IDs, that key must hold the group's Object ID.